**When a Claude Code plan leaves out files you expected**

If a proposed plan fails to mention the files you thought the change would involve, hold off on accepting it. Point out to Claude what was missed, then read through the new plan that comes back. Comparing the named files against your expectations is the check to make before accepting any plan from Plan Mode, the Claude Code mode that researches a request while leaving source files unedited.